**Lots of impressions, few clicks. Which skill in Google Search Console – Automations.app?**

Use `gsc-ctr-opportunities`. The plugin's Claude marketplace listing gives this skill two jobs. First, it prioritizes the items in Search Console that have high impressions but a low CTR (click-through rate). Those items can be whole pages or query–page pairs, meaning a search query taken together with a page that appears for it. Second, it drafts improvements to titles or snippets, which the listing describes as testable. The rewrites are drafts, and the skill, like all 12 in the plugin, is read-only. If your clicks have fallen from an earlier level, the plugin has a separate skill for that case, `gsc-click-drop-diagnosis`.